**Isn't the registry the authority on digests? Helm stopped our Claude Enterprise MCP tunnel change with `chart reference digest mismatch` and printed the registry's value.**

Leave that value out of your command, because the registry's digest in the error can belong to a chart that was replaced. Instead, compare both the chart version and the digest in your command with your own records or with the MCP tunnel releases page, and correct whichever is wrong. If both turn out to be right, contact your Anthropic account team. Should an urgent change come up while you wait, remove `:<chart-version>` from the chart address and keep the digest that you verified.